**Cutting Claude Managed Agents sandboxes off from the internet**

When an agent's commands need no network, a self-hosted Claude Managed Agents install on Kubernetes can restrict its sandbox pods to your servers and the dispatcher, the component that gives each session a pod. This takes a full replacement of the `egress` block in `cma-values.yaml`. The new block pairs the server's name with its cluster IP, selects the server pods by namespace and label, and sets the mode to `closed`:

```yaml
egress:
  mode: closed
  closed:
    hosts:
      - name: cma-server.cma-server.svc
        address: 10.96.0.20   # replace with the server's cluster IP
  cmaServer:
    pods:
      namespace: cma-server
      matchLabels:
        anthropic.com/role: server
    port: 8400
```